`POST /v1/deployments` and `GET /v1/deployments` are the two collection-level endpoints of the beta Deployments API in the Claude API. They share one path and differ only in HTTP method. The POST form is the Create Deployment operation, and the GET form is the List Deployments operation. Neither path contains a deployment ID.

```http
POST /v1/deployments
GET /v1/deployments
```